`ACCOUNTING_KEYWORDS` is the list in `accounting_email_listener.py` that holds the terms the Accounting Email Listener searches for. The listener is a Python Gmail script in the email-agent demo of anthropics/claude-agent-sdk-demos, and it flags accounting mail using words such as invoice, receipt, payment, bill, expense, budget, tax, payroll, financial statement, reimbursement, purchase order and audit, among many other financial terms. Custom terms go into the same list:

```python
ACCOUNTING_KEYWORDS = [
    'invoice', 'receipt', 'payment',
    'your_custom_keyword_here',
    # ...
]
```